**The Auto permission setting in Claude Science**

**Auto** is an option in the permission setting in Claude's message box that makes Claude ask for approval less often while you use Claude Science (beta). With **Auto** selected, Claude keeps working without stopping to ask about each step, and automated safety checks run before it takes most actions. Not everyone has the setting yet: it isn't available to you if your message box shows separate **Chat** and **Cowork** options.